**New to Claude plugins at work? Questions about where they come from**

*What is already set up when I open Customize > Plugins?*
Anthropic provides built-in marketplaces, which are collections of plugins, and the Knowledge Work marketplace is added by default.

*How do I get Anthropic's plugins for a specific field?*
On the Plugins page, click "Add," select "Add marketplace," and choose Browse Anthropic sources. The curated options include Life Sciences, Financial Services and Legal. Click "Add" beside your choice and finish with "Done."

*Am I stuck with Knowledge Work?*
No. To remove a marketplace, the default one included, locate it in the Plugins section, click the menu button in the right corner and select "Remove."

*What is the Shared with you section?*
It sits in the Plugins tab in Customize and holds plugins that colleagues have shared with you, something Team and Enterprise plans support. Each entry is labeled with its owner's name and is off until you turn it on. Review it first, the way you would review any plugin from outside Anthropic. Once enabled, its skills work the same as those of your other installed plugins.

*Is that the same as a plugin from my company?*
No. On Team and Enterprise plans, organization-managed plugins are distributed by an owner through plugin marketplaces, or approved by an owner for the organization library. You can't edit them, so the tooling stays the same for the whole team. Those marked available are on the Discover tab for you to add yourself, while others may be installed by default or required for you.